Charts, documents, and diagrams can contain fine detail that calls for a closer look. One solution is to equip Claude with a tool that crops part of the image and magnifies it for detailed analysis. The Claude Cookbook (platform.claude.com/cookbook) shows this approach in "Giving Claude a zoom tool for reading fine image detail," a recipe dated November 2025.